Members of a Team or Enterprise organization in Claude can, in some cases, connect to a custom connector (a link to a remote Model Context Protocol server) with no sign-in of their own. The option that allows this is named "Auto-connect." Only some organizations see it, and the order of work matters: add the connector first, then set up "Auto-connect."